If the Linked billing approval page offers a person nothing to link, look at roles and eligibility. The page needs a Claude organization that is eligible to link and in which the person is an Admin or Billing member; here none exists. Should the person go back to the developer's app, the app gets `access_denied`, an error that also has other causes. Linked billing is a Claude API beta.